**Decision Guide: Does an ELA Teacher Plan Need the Foundational Literacy Flag?**

Anthropic's `k12-lesson-differentiation` skill, included with Claude for Teachers, produces one teacher-facing plan and three student materials for a differentiated English language arts (ELA) lesson. The plan sometimes carries a foundational literacy flag, a warning placed under BELOW TIER. These questions decide whether it appears.

**Is the lesson for grades 6–12?** Leave the flag out unless there is a specific signal of a late-identified reading disability. According to the skill's ELA reference, below-level comprehension difficulty at these grades more likely comes from vocabulary gaps, thin background knowledge or weak inference skills.

**Is it for grades K–2?** Consider that phonics or decoding gaps are possible, especially when the student is receiving Tier 2 support. Comprehension scaffolds remain appropriate, but as concurrent supports and not as interventions for the root cause.

**Is it for grades 3–5?** Look carefully, because the reference ranks this band as the riskiest for misidentification. What presents as a comprehension problem may really be a fluency gap.

**Does decoding or fluency appear to be the primary barrier?** If so, Claude is told to add the flag. The example wording reads:

> "⚠ Foundational literacy note: If students cannot read this text aloud fluently, comprehension scaffolds will not close the gap — the prerequisite need is decoding/fluency intervention delivered separately. Read-aloud is an appropriate access bridge while that support is in place, not a substitute for it."

**Will students be allowed read-aloud or partner reading?** The skill accepts this as a below-level scaffold when the permission is teacher-side and not embedded in the worksheet. It bridges access for students with decoding gaps who receive phonics intervention separately, and it does not replace that intervention.